**Following a Managed Agents session's events from a terminal**

To see what a Claude Managed Agents session is doing while it happens, a developer can watch its events arrive live in a shell without writing application code. Put the session's ID in the variable `SID` and ask for YAML formatting. The `ant` CLI provides this through its beta session events command: `ant beta:sessions:events stream --session-id "$SID" --format yaml`.